The `anthropic_beta_environment` data source, part of the public beta Anthropic Terraform provider (`anthropics/anthropic`), accepts two inputs. The first, `environment_id`, is a String and is required. The second, `betas`, is a List of String and is optional. Every other attribute in the schema, such as `name`, `scope` and `config`, is read-only, meaning the configuration reads those values but cannot set them.

```text
Required: environment_id (String)
Optional: betas (List of String)
```